`authorization_endpoint`, `pushed_authorization_request_endpoint` and `token_endpoint` are published in the discovery document for signing in with Claude, which is in beta. Each resolves to a URL on `auth.claude.com`:

```
authorization_endpoint                 https://auth.claude.com/oauth/authorize
pushed_authorization_request_endpoint  https://auth.claude.com/v1/oauth/par
token_endpoint                         https://auth.claude.com/v1/oauth/token
```

The authorization endpoint's path has no `/v1` prefix, while the other two paths do. Endpoints can change during the beta.